Developers who want review of a plugin to begin before they publish its code don't have to open the repository yet. Both validation and submission to Anthropic's directory work while the GitHub repository is still private. The limit comes at the end: a directory listing can't go live until the repository that holds the plugin has been made public.